**Got a `ccr_agent_proxy_credential_rotated` event with no Bundle ID, and the credential ID didn't change. What causes that in Claude Tag?**

A sign-in or an automatic renewal replaced the secret of an `oauth2_authorization_code` credential. For that credential type, the Activity Feed records the rotated event without a Bundle ID, and the credential holds on to its `id`. Make sure your parser doesn't require `profile_id`, the field that normally carries the Bundle's `id`.

An `mcp_oauth` credential looks different. A sign-in for one appears in the feed as one credential being created and another being deleted. The Claude Tag API is in beta for Claude Enterprise organizations only, and the feed records changes while the Compliance API is on.